A sports-club federation feeds enormous rulebooks to Claude Fable 5.1 and gets long explanatory guides back. The developer would like a cheaper model but assumes that paying less means a smaller input limit and shorter answers.

On Claude Platform those two limits are identical across Claude Fable 5.1 and the current lineup: a 1M-token context window and 128K max output on the synchronous Messages API. What changes is the base price per million input / output tokens. The last column shows a month of 10M input and 1M output tokens.

| Model | Price | Example month |
| :-- | :-- | :-- |
| Claude Fable 5.1 | $10 / $50 | $150 |
| Claude Fable 5.2 | $8 / $40 | $120 |
| Claude Opus 5.6 | $4 / $20 | $60 |
| Claude Sonnet 5.6 | $2 / $10 | $30 |
| Claude Haiku 5.5 | From $0.10 / $0.50 | From $1.50 |

Haiku 5.5's figures are starting prices.